**Validation is rejecting my plugin over a link in `.mcpb-cache`. I thought symlinks only caused warnings?**

A local source that is or traverses a symlink does get just a Warning, but this case is stricter. When a plugin ships a link at a `.mcpb-cache` folder, or inside one, Claude Code's `claude plugin validate` reports an Error against `plugins[i].source` in `marketplace.json`:

```
<path> is a link. Claude Code may unpack the plugin's MCP bundles through it and write outside the plugin. Delete it.
```

The risk is that Claude Code might unpack the plugin's MCP bundles by way of that link, which would put files somewhere outside the plugin. Remove the link at the path shown and validate again.